Claude Science is Anthropic's product designed for scientific discovery across research, publication and analysis. Anthropic says it works through research like a skilled biologist, running analysis and tracing every step. For bioinformatics, teams process genomic data through Claude Science with validated pipelines. Claude connects to 10x Genomics and Benchling, then delivers annotated, reproducible reports that can be shared with cross-functional teams without providing complex code.